Many connector tool calls end up labeled neither read nor write in the Claude API's beta Get Connector Usage endpoint (`GET /v1/organizations/analytics/connectors`; Claude Enterprise plan, `read:analytics` scope). That is common, since the read-only annotation the split depends on is optional in the MCP spec and gets discarded whenever connector access controls are active. To judge how much of a day's classified activity the read and write figures really describe, check the field that collects the calls without a trusted annotation, `unclassified_call_count`.